An identifier like `ekey_01SDCCSbTxrXDpWc1phhtcfK` names a Claude API external key config: it is a tagged ID beginning with `ekey_`. On Claude Platform on AWS the identifier can instead be the ARN of an AWS KMS key. Either form arrives in `id`, alongside `attachment`, `created_at`, `updated_at`, `display_name`, `geo`, `provider_config`, `user_profile_id` and `type: "external_key"`. Together these fields make up the `ExternalKey` object that `POST /v1/organizations/external_keys` sends back.